**Q: Does the Claude Code workflow in Anthropic's commerce blueprint just generate the same architecture every time?**

Not in one customer's experience. A company quoted in Anthropic's article "Building commerce agents with Claude" said its engineers ran the Claude Code workflow twice and got two different architectures back, each designed to what they had asked for. The same engineers had both of the blueprint's commerce agents, the shopping agent and the merchant agent, running locally in well under an hour, and live conversations worked on the first attempt. The company concluded that for a team starting from scratch, this "turns days of agent scaffolding into hours."